**How to tighten a fetcher and writer split in Claude Managed Agents (beta)**

Splitting reading from acting is one of three recommended designs for work that involves both untrusted input (text that outsiders can write) and action. The other two are a narrow custom tool that your application runs, validates and holds the credential for, and human approval with `always_ask`. In the split, one multiagent session runs a lead agent, which hands tasks to a fetcher that reads the web and to a writer that changes files or records. The lead names both in the `predefined_agents` list of its `subagents`.

Suppose the writer's `write` tool must move from `auto` to `always_ask`. Follow these steps:

1. Update the writer agent with the new policy.
2. Update the lead. It holds on to the writer version it pinned. The same is true of any agent that lists the writer in the `predefined_agents` list of `workflows`.
3. Point each deployment at the new version of the agent it runs, because a deployment pins a version.
4. Start a new session.

Step 4 is required because a session update cannot alter the permission policies or enabled tools of agents other than the one the session runs.

An existing session can still be tightened in part. Once it is `idle`, update its tools, sending the full `tools` array since the update replaces it. Domain lists are the part that spreads: new `allowed_domains` and `blocked_domains` values on the web tools of the agent the session runs apply to all the other agents too, and each agent picks them up on its next turn.